Jonah, a product manager, just joined a project channel in Slack. He has a question about how a feature is implemented, but he doesn't know whether Claude can see any code from here. His plan was to message a few engineers and ask who set things up.

Claude Tag can tell him directly. He posts this in the channel:

```text
@Claude what can you access from this channel?
```

The reply shows the channel's connections, meaning the outside services Claude can use there, and it also lists which repositories the channel can reach. For repository work, Jonah looks for the Code connection to GitHub, which is required, and for the repository he cares about.

If the connection is missing, an admin can add it. If the repository is listed, Jonah names it in his first message and asks his question.